An online shop written in PHP is adding an order assistant that uses Claude. The developer has seen Python colleagues skip writing input descriptions altogether, and he is looking for the same shortcut. PHP works differently. The Claude API Tool Runner (beta) generates schemas in Python, TypeScript, Java, Go and Ruby, but PHP's `BetaRunnableTool` wraps a run closure around a schema that the developer writes by hand.

He supplies a `name`, a `description` and an `input_schema` in JSON Schema form:

```json
{
  "name": "get_order",
  "description": "Call this when the user asks about the status of an order",
  "input_schema": {
    "type": "object",
    "properties": {
      "order_id": {"type": "string", "description": "The order number"}
    },
    "required": ["order_id"]
  }
}
```

The same raw format serves two other cases: the manual approach to tool use, and SDKs that have no tool runner support.